On the first-party Claude API, data residency (geographic control of inference through `inference_geo`) lists 18 models, and the Messages API list matches the Managed Agents list exactly. It holds Claude Fable 5.2, 5.1 and 5; Claude Mythos 5.2, 5.1 and 5; Claude Mythos Preview; Claude Opus 5.6, 5.5, 5, 4.8, 4.7 and 4.6; Claude Sonnet 5.6, 5.5, 5 and 4.6; and Claude Haiku 5.5. No other platform's list includes Claude Mythos Preview.